**Question: How can I distinguish failures that are my fault from failures on the server side in Claude batch results? TypeScript, please.**

Look at the API error's `type`. For a Message Batches API result whose `result.result.type` is `"errored"`, the error object is nested at `result.result.error.error`, with `error` appearing twice:

```typescript
if (result.result.type === "errored") {
  const apiError = result.result.error.error;
  if (apiError.type === "invalid_request_error") {
    console.log(`Fix ${result.custom_id} before retrying`);
  } else {
    console.log(`Retry ${result.custom_id} as is`);
  }
}
```

An `"invalid_request_error"` is a validation error, so the request has to be corrected before you send it again. Treat any other error type as a server error, which is safe to retry. Sorting failures into these two groups by `custom_id` gives you a fix list and a resend list.